**Q: I'm new to this. How would my team make its own custom agent on monday.com, and can it run on Claude?**

The capability for that is called monday Agents. As an August 2026 claude.com article describes it, teams build custom agents using prompts, and they can choose Claude as the agent's model. The monday.com platform then gives the agent a name, a face, and a place on the board where anyone can assign it work. monday Agents is one of four capabilities through which customers use Claude inside monday, along with Bring Your Own Agent, Pre-built Agents, and the Claude Coding integration.